During an internal test, a security analyst runs a command inside an agent's pod and connects to a port on the machine hosting it, even though that machine's address falls in a blocked private range. She files it as a policy bug.

It is a known boundary of the `cma-sandboxes` Helm chart, which runs self-hosted Claude Managed Agents sandboxes on Kubernetes. The chart's network policies, `cma-sandbox-internet` and `cma-sandbox-baseline`, do not govern traffic from a sandbox pod to the cluster's own nodes. Kubernetes always allows traffic between a pod and the node it runs on, and most policy engines do not apply address-range rules to cluster nodes.

The fix therefore lies with whoever operates the nodes: the ports a node listens on must be closed on the nodes themselves, rather than through the chart's address ranges.